**`ContextManagementCapability` (Claude Models API)**

`ContextManagementCapability` is the Claude Models API object that gives context management capability details for a model. It has a `supported` boolean and one field for each of three strategies: `clear_thinking_20251015`, `clear_tool_uses_20250919` and `compact_20260112`. Every strategy field holds either null or a `CapabilitySupport` object, whose own `supported` boolean says whether the model supports that strategy.

```
ContextManagementCapability object
  clear_thinking_20251015: CapabilitySupport or null
  clear_tool_uses_20250919: CapabilitySupport or null
  compact_20260112: CapabilitySupport or null
  supported: boolean
```